**Why doesn't the cache lookback find my static system prompt?**

*I've used Claude prompt caching for a while. I thought the lookback scans backward from the breakpoint and reuses whatever is unchanged. My only breakpoint is on a block with a per-request timestamp, and I never get reads.*

The lookback, the API's search for earlier cache entries behind your breakpoint, only finds entries that previous requests wrote at their own breakpoints. It does not discover stable content that was never written as an entry.

Writes happen only at the breakpoint, the block marked with `cache_control`. Yours includes a timestamp, so the hash of the prefix differs on each request and never matches. No request wrote an entry ending at your static system prompt either. Move the marker to the last block that stays identical across requests.